Activity Feed entries for `org_user_trusted_devices_revoked` report more than the audit log does about Admin API sign-outs (beta) of Claude Enterprise members. The feed applies to organizations that have the Compliance API. It gives counts of the trusted devices and sessions that the request ended. It also includes requests that stopped partway, shown with `completed` set to `false`, which the audit log leaves out.